Outreach email cannot be undone once sent, it carries the owner's name, and one wrong send can end a relationship that took years to build. For that reason an owner's "yes, looks good" about the first message is not treated as permission to queue the whole sequence. Claude has to spell out how many messages will go, to whom, over what period and from which address, then wait for consent, for each batch and each stage. The outreach-composer skill in Anthropic's Small Business plugin sets this requirement.